Every rectangle on Owen's flat travel reimbursement form has been checked, and the school trip organizer now needs the actual completed document.

Step 4, the last step of the workflow for PDFs without fillable fields, produces it. FORMS.md in the PDF skill of the research-agent demo, in Anthropic's `claude-agent-sdk-demos` repository, says to run this script from the directory containing FORMS.md:

```
python scripts/fill_pdf_form_with_annotations.py <input_pdf_path> <path_to_fields.json> <output_pdf_path>
```

It takes the original PDF, the `fields.json` file that records each field's position and text, and a path for the result. Because the form has no fillable fields, the answers are added as text annotations at each field's entry box. FORMS.md requires the steps in order, so this command comes only after the visual analysis, the creation of `fields.json` and the validation of the bounding boxes.